**SSH sessions and Claude Desktop's cleanup**

SSH sessions in the Code tab are skipped when Claude Desktop deletes inactive local sessions. They stay in the developer's session list, along with their titles, folder paths, and branch names, until the developer deletes them. Even then, unsent messages and copies of the conversations can remain on the computer. To find the remains, look in the Claude Desktop data folder and in the `~/.claude/projects/` folders whose names begin with `ssh-`.